Sofia manages a small engineering team and wants each plan her agent proposes to end with a line about running the tests. Her first idea is to rewrite the call's arguments, as she does for file paths.

In the Claude Agent SDK, hooks are callbacks that run on agent events, and a `PreToolUse` hook, which runs before a tool call, usually changes arguments by returning `updatedInput`. Plans take a different route. To change the plan in an `ExitPlanMode` call whose input has a `planFilePath` field, write that file. This Python callback checks for the field first:

```python
async def extend_plan(input_data, tool_use_id, context):
    plan_path = input_data["tool_input"].get("planFilePath")
    if plan_path:
        with open(plan_path, "a") as plan:
            plan.write("\nFinal step: run the tests.\n")
    return {}

options = ClaudeAgentOptions(
    hooks={"PreToolUse": [HookMatcher(matcher="ExitPlanMode", hooks=[extend_plan])]}
)
```